# Copy review: the "Connect Claude" panel

A product team drafted interface text for Linked billing, the beta Claude Platform OAuth feature through which a customer approves an app and then pays for its Claude API requests from their own Claude organization. The reviewer's edits follow.

**Draft heading:** "Anyone on your team can connect."
**Edit:** "Someone with the Admin or Billing role in your Claude organization needs to approve this." Those are the roles that can approve, so the draft would send the wrong people into the flow.

**Draft button:** "Connect", with nothing next to it.
**Edit:** Print the name of the account in our product that will be linked, right beside the button.

**Draft helper text:** none.
**Edit:** "On the approval page, check which Claude account is displayed before you approve."

**Draft billing line:** "Claude costs will go to your organization."
**Edit:** "Your organization pays only for the Claude usage that you and your users cause in this product." That is the limit on what we may bill, and customers should read it before linking.

**Draft success message:** "Billing is active!"
**Edit:** "Your Claude organization is linked." A completed code exchange proves that the connection exists and no more. An organization can link before Anthropic can bill it, for example while it still has no billing set up.

**Reviewer's scheduling note:** These strings need to ship before real customers link. The order is to get the flow working with our test customer, a second Claude organization that we own, and then to publish the OAuth app so that customers can link it.